**Effort and budgets in Claude API cost optimization**

Effort and budgets are the first tradeoff levers in the ordered workflow for cutting Claude API spend per completed task. The levers ahead of them (prompt caching, input-token hygiene, loop hygiene, output-token hygiene and batch processing) lower the bill without lowering output quality. Starting with effort and budgets, each lever gives up some capability in exchange for lower cost, and that includes model choice and multi-model architectures. For that reason they are swept against the project's eval, changing one thing at a time.